**One model for budgeted thinking across all providers?**

*I maintain a multi-cloud wrapper with a legacy `budget_tokens` code path. Is there a single Claude model I can test it against everywhere?*

Use Claude Haiku 4.5. No other model has extended thinking (a per-request reasoning budget on the Messages API) available on every platform that supports the feature. Its coverage spans the Claude API, Amazon Bedrock, Amazon Bedrock (bedrock-runtime), Claude Platform on AWS, Claude Models on Google Cloud in both Anthropic managed and Google managed forms, and Microsoft Foundry hosted on either Azure or Anthropic.

Claude Opus 4.5 comes close but lacks support on two of them: the Amazon Bedrock offering that isn't bedrock-runtime, and Azure-hosted Foundry.